10,000 is the number of scientists worldwide who, according to Anthropic, can begin using Claude at no cost. The route runs through a verified principal investigator, who receives a Claude Team subscription plan and then brings in the research group, paying nothing for a Standard seat or $15 a month for a Premium seat. Availability is limited and final pricing is confirmed after verification at sign-up. This offer is the Claude Team plan for scientists.